**Q: Where's the batch-wide region option in the Claude Batch API? I assumed one location gets chosen for the whole job.**

Location is set on the individual requests. The Batch API supports `inference_geo`, the parameter that controls where model inference runs, and each request in a batch can specify its own value. One batch can therefore hold some requests marked `"us"` (US-based infrastructure only) and others marked `"global"` (any available geography).

The usual conditions for the parameter still matter. It's supported on Claude 4.6 and later models, and its value has to be among the workspace's `allowed_inference_geos`. When a request leaves it out, the workspace's `default_inference_geo` is the fallback.